The Compliance API's file content endpoint serves claude.ai's stored version of a Claude Enterprise file, and that version can differ from the user's upload. An image may arrive as a processed copy. Some documents attached to chats, for example Word files, PowerPoint files, and some PDFs, were stored as the text extracted from them. For those, the endpoint sends the extracted text under the original file name, and the Compliance API offers no way to get the original document.